**Case study: two MCP servers behind one tunnel domain**

A team runs a wiki server and a ticket server in its private network, both reached through one MCP tunnel on Claude Platform (research preview). The tunnel's **Domain** is `abcd1234.tunnel.anthropic.com`. The proxy in the team's tunnel stack has a `routes` map that sends the subdomain `wiki` to the first server and `tickets` to the second. Both servers expect the path `mcp`.

Once the stack was running, the team had two ways to use these servers: call them from the Messages API, or add one to an agent when creating a Claude Managed Agents session. It chose sessions, with one new agent per server.

For the first agent, a developer typed `wiki` in **Subdomain** and `mcp` in **Path** in the Claude Console's Create session dialog box. **Resolves to** displayed `https://wiki.abcd1234.tunnel.anthropic.com/mcp`. For the second agent, only the subdomain changed, which gave `https://tickets.abcd1234.tunnel.anthropic.com/mcp`. The subdomain comes from the proxy's configuration, while the path comes from what the server expects.

While the developer set up the first agent, a warning appeared beneath **Environment** saying that the environment blocks MCP servers. The developer clicked **Edit environment**, and the environment opened in another browser tab. The **Allow MCP servers** checkbox was left unchecked, which is the recommended setting. Instead, the host from the **Resolves to** line, `wiki.abcd1234.tunnel.anthropic.com`, went into **Allowed hosts** under **Networking**, followed by **Save**. The entry is the host alone, without the scheme or the `/mcp` path. For the ticket agent, the host on its own **Resolves to** line is `tickets.abcd1234.tunnel.anthropic.com`.